Files API uploads are worth considering for large PDFs sent to Claude. The developer uploads the PDF, then refers to it by `file_id` in the request, which keeps the request payload small. That benefit has a boundary: a request involving a large PDF can still fail before it reaches the page limit, even with a `file_id` reference. Splitting the document into sections is the thing to try in that case.